Suppose an invoice pipeline passes each Claude reply straight to a JSON parser and expects the same fields every time. The Claude API meets that need by holding the response to a JSON schema that the developer provides, so that any response finishing normally is valid and can be parsed. This capability is called structured outputs. It doesn't arrive as an extra tool. It is an enhancement to parts of the Messages API that already exist, namely the format of the response and/or the validation of tool parameters.